# Briefing: Blog Posts in the Confluence Cloud REST API

**Summary.** The confluence-api skill in Anthropic's claude-tag-plugins repository includes an endpoint reference that treats Confluence blog posts as having the same shape as pages. Swapping the resource name in a page call gives the blog post call.

**What carries over from pages.** `GET /api/v2/blogposts` lists posts and takes the same parameters as the page listing. Updates and deletes at `/api/v2/blogposts/{id}` obey the version rules of pages, where an update sends the version number that was read plus one.

**What differs.** A new post is created without a `parentId`:

```
POST /api/v2/blogposts

{"spaceId","status","title","body":{...}}
```

**Discussion on a post.** Footer comments, the thread at the bottom, are read from `GET /api/v2/blogposts/{id}/footer-comments`. To add one, send `POST /api/v2/footer-comments` with a `body` and `blogPostId`. Exactly one parent field is allowed per request, and the alternatives to `blogPostId` are `pageId`, `parentCommentId`, `attachmentId` and `customContentId`. Replies to a comment appear at `/api/v2/footer-comments/{id}/children`. Editing a comment with `PUT /api/v2/footer-comments/{id}` uses the body `{"version":{"number":<version you read + 1>},"body":{...}}`.

**Labels on posts.** `GET /api/v2/blogposts/{id}/labels` shows the labels on one post, and pages, spaces and attachments have matching `/labels` endpoints. For the reverse lookup, `GET /api/v2/labels/{id}/blogposts` returns the posts carrying a label, where `{id}` is the numeric label ID; `/pages` and `/attachments` under the same label path do this for other content. The full set of labels is listed by `GET /api/v2/labels`, whose `prefix` parameter takes `global`, `my` or `team`.